A contributor to the `anthropic` Ruby gem accepts a hash from users and forwards it in a request, then finds that one field appears twice in what was sent. CLAUDE.md in `anthropics/anthropic-sdk-ruby` records this very bug: a stray `"model"` string key once duplicated the field on the wire. Request bodies in the SDK are symbol-keyed, so a user hash's string keys should be normalized once, at the boundary where the hash enters.

Two related rules apply to the same code. Wire names, the field names the API actually receives, come from `Converter.dump`, so the request carries `format`, not `format_`. A `Time` value goes out as RFC 3339, produced with `iso8601` and never with `to_s`. She normalizes the keys at the entry point, takes field names from `Converter.dump` and serializes her timestamps with `iso8601`.